Loading cost data into a ledger kept in dollars takes two steps for each value: read the text as a decimal number, then divide it by 100. A Python helper can do both:

```python
from decimal import Decimal

def to_dollars(amount: str) -> Decimal:
    return Decimal(amount) / 100
```

Given `"41280.000000"`, it returns the value 412.80, meaning $412.80 USD. The decimal type matters because values that might pass several million dollars should not go through binary floating point. These cent-denominated strings are the amount fields of the Claude Enterprise Analytics API.